**Q: New to Claude Code here. My team pays through the Anthropic Console, so how do I log in that way? Also, I work in VS Code and would love to pick a session back up from my phone.**

Claude Code 2.1.79 covers both. To authenticate with the Anthropic Console, which means API billing, add the `--console` flag to the login command:

```bash
claude auth login --console
```

For the phone question, the same release brought `/remote-control` to VS Code. Running it bridges your session to claude.ai/code, and from there you can continue the work in a browser or on a phone.